**Look for the grant in Google Cloud before choosing a command**

A plan for an Enterprise Frontier Safeguards (beta) customer-owned Google Cloud Storage bucket can flag one of its grants for replacement. Decline to apply that plan, then check whether the grant exists in Google Cloud. Finding it means running `terraform untaint` on its address. Not finding it means running `terraform state rm` on its address and applying again afterward. The plan wording that signals this situation is that a grant "is tainted, so must be replaced."